**Output limit reached, or bad syntax emitted**

A document passed as a tool argument may stop partway through when the response runs into `max_tokens`. Separately, the model may produce argument text that is not valid JSON at all. These are the two failure modes for user-defined tools on streamed Claude API requests once server-side buffering is disabled. In either case the damage shows up in the accumulated `partial_json` fragments, and the tool setting that exposes a client to it is `eager_input_streaming: true`.